**Design note: a GitHub-synced plugin marketplace with group targeting on Claude Enterprise**

*Goal.* Keep plugin content in a GitHub repository while controlling who receives each plugin from Claude's Organization settings > Plugins & skills.

*Content flow.* Developers push changes to the connected repository. An admin then opens the "Marketplaces" tab, finds the marketplace and clicks "Update" to sync it with the repository's current state. A changed plugin becomes a new version, and prior versions remain in its version history. Enabling "Sync automatically" adds two triggers: a pull request merged into the default branch, and a direct push to that branch once the repository's webhook is set up.

*Audience.* Enterprise plans support group-level access, which overrides a plugin's org-wide installation preference for chosen groups. One plugin can be auto-installed for Engineering, offered to Legal and hidden from all others. The person configuring it must be an Owner or have a custom role that includes managing the organization's libraries. The path is the "Inventory" tab, the plugin's row menu, "Group access…", then "Add groups" beside Install targeting, where the admin picks a group and a preference. SCIM-provisioned groups from the identity provider and manually created groups are equally usable.

*Why the layers stay independent.* Re-syncing a GitHub- or GitLab-connected marketplace (GitLab support is in beta) leaves group overrides intact. They survive even a sync that removes the plugin, and they take effect again if a same-named plugin returns to that marketplace.

*Risk.* Deleting a group strips its overrides from every plugin. Its former members revert to the org-wide setting unless another of their groups has a setting of its own, so check the org-wide preference before removing a group.